Adverse events (AE), serious adverse events (SAE) and unanticipated problems (UPs) still have to be captured after a participant stops the study intervention while staying in the trial. Reasonable efforts to carry out the protocol-specified safety follow-up procedures are mandatory, and the protocol describes how follow-up of these participants will continue. The requirement is set out in Section 7.1, Discontinuation of Study Intervention, of the NIH/FDA protocol template that accompanies the clinical-trial-protocol skill in Anthropic's anthropics/healthcare repository.